The Breezing connector links Claude to Breezing's crypto accounting software and includes tools that change data as well as tools that list it. According to Breezing's listing in the Claude marketplace, each tool that changes data carries a flag. The listing says the result is that Claude asks the user to confirm before it writes.